Kenji maintains a bug-triage agent built on the Claude API, and he is drafting a paragraph of instructions telling it to look at its saved notes before touching any ticket. He wonders how to word it so the check happens at the start of a session.

If he uses the memory tool, `memory_20250818`, that protocol is already supplied. The Claude API auto-injects a system prompt that establishes the memory-checking behavior, with the rule "always view your memory directory before doing anything else". In the Claude Cookbook's demonstration run, the agent's first action on turn 1 was the memory call `view /memories`. Kenji's part is on the client side, since the API provides no storage: his application must answer the `view` command by listing the directory, or by reporting that it is empty when no notes exist yet.